**Review checklist for an Android Zoom Meeting SDK integration**

A reviewer reading the join and start code of an Android app can test it against the "Android Join/Start Pattern" in the partner-built Zoom plugin for Claude, found in Anthropic's `knowledge-work-plugins` repository. The four questions below come from its three guardrails and from one timing rule in its attendee flow.

*Is the secret hardcoded in the app?* It must not be. In the pattern, creating the short-lived SDK signature/JWT is the backend's task, so a secret written into the Android code is a departure from the pattern and should be flagged.

*In what form are meeting identifiers handled?* The guardrail reads, "Normalize meeting identifiers as strings of digits." The reviewer should find the place where this normalization happens and confirm that the result is a string made up of digits.

*Does the code treat SDK callbacks as asynchronous?* Callbacks are the functions through which the SDK reports results and events to the app. The pattern says to regard their thread behavior as asynchronous and to avoid blocking the UI. Code that stalls the interface on account of a callback breaks this guardrail.

*When does the app subscribe to meeting status callbacks?* In the attendee join flow, the subscription has to be in place before the join call returns. If the app registers for meeting status only after that call has come back, the order is wrong, and the subscription should be moved earlier.